**Q: Claude Tag says "The allowed hosts can't include the token endpoint's host", but I never typed the token endpoint's host into that list. What is it detecting?**

Check your wildcards. While you connect an authorization server in Claude Tag's federated agent access, this error appears when two things are true together. First, an entry in **Allowed API hosts** covers the host of your token endpoint, and a wildcard in an entry can cover it even though you never typed the host out. Second, the token endpoint's address has no folder of its own.

"A folder of its own" means a path part like `/oauth2` in `https://auth.example.com/oauth2/token`. Either a token endpoint on a different host from the APIs or an address with such a folder satisfies the check.